When a connected third-party platform calculates something about a portfolio and returns it, such as an allocation, a nearest model, a risk figure, a stress scenario, a fund health reading, a fund idea or an asset-class exposure breakdown, Claude needs instructions for how to handle that output. In Anthropic's Claude for Financial Advisors plugin, those instructions live in the file partials/rules/platform-analytics.md, titled "Reading platform analytics." They extend to all such platform-computed figures and findings about a portfolio.